So that users can work with Claude without disrupting their workflows, Asana placed its AI features inside its own interface. The Claude-based features listed in Anthropic's customer story include Smart summaries, Smart status, Smart chat, Smart goals, and Smart workflows built with AI Studio. All of them belong to the offering called Asana AI.